Six criteria are scored when skill-creator's blind comparator rates outputs A and B. Three concern `content`: `correctness`, `completeness` and `accuracy`. Three concern `structure`: `organization`, `formatting` and `usability`. Next to them stand a `content_score`, a `structure_score` and an `overall_score` for each output. All of this is stored under the `rubric` key of `comparison.json`, as defined for skill-creator in the anthropics/claude-plugins-official GitHub repository. In the schema example, output B's three scores are:

```json
"content_score": 2.7,
"structure_score": 2.7,
"overall_score": 5.4
```